**Running an agent that doesn't match Claude Code's default identity**

Consider a non-coding agent working in a pipeline with no person watching. Claude Code's default system prompt is a poor match when the identity, the surface, or the permission model is different in this way, so the prompt should be replaced. Pass the new text inline with `--system-prompt`, or load it from a file with `--system-prompt-file`. Before doing so, account for the cost: none of the default prompt survives, safety instructions and tool guidance among it, and you must provide anything the task continues to depend on.